# Case study: a central platform team and a newly linked subsidiary

A company runs several Claude Enterprise organizations under one parent organization and has just linked another. The central team wants to see that subsidiary's plugins through the Plugins API and then change one plugin's served version.

**First attempt.** The team takes its own `read:plugins` key and adds the subsidiary's ID in the `organization_id` query parameter. The response is `404`. Keys with `read:plugins` or `write:plugins` work only in the organization they were created in, and a key that cannot read linked organizations gets `404` when it names any other one.

**Second attempt.** The team switches to a Compliance Access Key created for all linked organizations. It holds `read:compliance_org_data`, the Compliance API's scope for effective settings and for organization metadata: names, types, roles and groups. With the Compliance API on, that key reads plugins with no second key, and the listing succeeds. A `read:org_audit` key created for all linked organizations would also have worked.

A `404` here would have had other explanations: the subsidiary is not under the key's parent, or the API is not available to it.

**A dependency to note.** If the Compliance API is turned off, this key's `GET` requests return `400` unless it also has `read:plugins` or `read:org_audit`. A key with no organization of its own gets `404` instead.

**The write.** `organization_id` is accepted on any `GET` endpoint but not on writes, so the version change needs a `write:plugins` key created in the subsidiary itself.

When the team later omits the parameter, a key reads its own organization; a key without one must always pass it.